**Q: To find the best cash generator in a peer group, I'd expect the comps-analysis skill to lean on EBITDA. Correct?**

No, EBITDA is skipped for that question. In the decision framework of Anthropic's comps-analysis skill (market-researcher plugin, financial-services repository), "Which is the best cash generator?" calls for FCF (free cash flow), FCF Margin, FCF Conversion and CapEx intensity, and it leaves out both EBITDA and P/E ratios. An EBITDA-based measure does appear under a different question. For "Which company is growing fastest?" the skill focuses on Revenue Growth %, EBITDA CAGR (the compound annual growth rate of EBITDA) and User/Customer Growth, and it skips margin metrics and leverage ratios.